**What the Demographic and Health Surveys MCP does not expose**

The Demographic and Health Surveys (DHS) MCP on the Claude marketplace is a Model Context Protocol integration that works with the DHS Program's public aggregate-indicator API. It exposes no individual-level survey records. Those records, known as microdata, are outside what the MCP returns, and its listing states that "microdata access remains governed by DHS's existing registration flow." Adding the MCP to Claude therefore provides aggregate indicators and leaves the registration route to microdata as it was.